A coding agent has a planning stage in which Claude only proposes changes, followed by a stage in which it may edit files. Its developer switches stages by swapping in a different top-level system prompt, and requests after the swap can fail with a 400 error.

On Claude API models with preserved thinking, such as Claude Opus 5.6, changing the system prompt can invalidate the thinking produced after it. The top-level system prompt should be identical on every request. On a model that accepts system messages, the new instruction goes into `messages` as an appended message with `role: "system"`:

```json
{
  "role": "system",
  "content": "Plan mode is off. You can edit files."
}
```

Claude treats this message as coming from the operator, meaning the developer who runs the application. Nothing sent earlier changes, so the thinking from the planning stage stays valid.